Three models sit behind a museum audio-guide generator: `claude-haiku-4-5-20251001` drafts captions, `claude-sonnet-4-6` translates them, and `claude-opus-5-6` writes the long tours. The developer wants one monitoring view and needs to know whether any of the three would be missing.

All three are supported by OpenTelemetry export from the Claude API, which emits spans for model requests and tool uses to an observability platform. The supported models are:

- `claude-fable-5-2`, `claude-fable-5-1`, `claude-fable-5`
- `claude-mythos-5-2`, `claude-mythos-5-1`, `claude-mythos-5`, `claude-mythos-preview`
- `claude-opus-5-6`, `claude-opus-5-5`, `claude-opus-5`, `claude-opus-4-8`, `claude-opus-4-7`, `claude-opus-4-6`, `claude-opus-4-5-20251101`
- `claude-sonnet-5-6`, `claude-sonnet-5-5`, `claude-sonnet-5`, `claude-sonnet-4-6`
- `claude-haiku-5-5`, `claude-haiku-4-5-20251001`

To start receiving spans, an organization admin adds a destination (the platform's OTLP endpoint plus credentials) in the Claude Console, and the generator's code needs no change.